**Is credential management for Claude Tag Bundles generally available? I was about to describe it to my team as a stable API that any Claude organization can call.**

That description would be wrong on both counts. The Claude Tag API is still in beta, and its beta header is `experimental-claude-tag-2026-10-21`. It is also limited by plan: Claude Enterprise organizations can use it, and other organizations can't.

Both conditions cover the credential operations. A Bundle holds the credentials that Claude uses to call outside services from Slack, and adding, reading, updating and deleting them programmatically all go through this same beta, Enterprise-only API. Tell your team that it is a beta feature and that access depends on being a Claude Enterprise organization.